**How to add a custom connector to Claude**

A connector lets Claude access an outside service, retrieve data from it and take actions in it. A custom connector is one you add yourself by pointing Claude at a remote MCP server. Custom connectors are available on Claude, Cowork and Claude Desktop for Free, Pro, Max, Ultra, Team and Enterprise plans. A Free user can have only one.

1. Click "Add," hover over "Custom," and select "Web."
2. Type a name. Users will see this name in the connectors list.
3. Enter the remote MCP server URL and click "Continue."
4. Check the authentication settings that Claude detected. Change them if your server needs something different, then click "Continue."
5. Under Authentication, decide how people connect to the server: "Sign in now," "Sign in when needed," or "No sign in."
6. Under OAuth client, decide how Claude identifies itself to the server's authorization server: "Use Claude's published identity (Recommended)," "Register automatically," or "Use your own OAuth client." This setting is hidden if you chose "No sign in."
7. If the server authenticates with an API key, a bearer token or another fixed credential instead of OAuth, add it under Request headers. Claude sends it on every request.
8. Click "Add," then connect the same way you would connect a connector from the Connectors Directory.

A custom connector can link Claude to a service that Anthropic hasn't verified. Connect only to servers run by organizations you trust, and review the authentication permissions carefully.